**Fast mode and the starting model of new Claude Code sessions**

Fast mode affected which Opus a new session started on after Claude Code 2.1.354, released December 21, 2026. In the terminal and in VS Code, a new session with fast mode on was changed to stay on Opus 5.5 where Opus 5.6 can't run fast. A user who wants the newer model in that situation picks Opus 5.6 in the model menu, which switches the session.